The code execution tool in the Claude API runs in a Python 3.11 container that already includes libraries for analysis, plotting and mathematics. The data science group consists of pandas, numpy, scipy, scikit-learn and statsmodels. Visualization is covered by matplotlib and seaborn. For math, sympy and mpmath are available. All nine are pre-installed.